**How to Review a Draft of Sections 10.4 to 10.6**

The clinical-trial-protocol skill in Anthropic's anthropics/life-sciences repository writes operational protocol text in Step 4, "Clinical Protocol Operations and Statistics", defined in `references/04-protocol-operations.md`. These checks compare a draft with the skill's own guidance.

1. **Compare lengths with the line budgets.** The skill allots about 30 lines to 10.4 (Future Use of Stored Specimens and Data), 40 to 10.5 (Key Roles and Study Governance) and 50 to 10.6 (Safety Oversight).

2. **Read the specimen disclosures in 10.4.** The text should say that stored blood, tissue and other samples are coded or deidentified, and that future research is not yet specified but may include genetic/genomic studies or biomarker discovery. It should mention sharing with academic or commercial researchers and potential commercial use that brings the participant no financial benefit. Both conditions for returning future results must be present: clinically actionable and approved by the institutional review board.

3. **Confirm the biostatistician's duties in 10.5.** They are writing the statistical analysis plan (SAP), reviewing and validating sample size, generating the randomization schedule, performing analyses (interim ones if planned), preparing statistical sections and supporting regulatory submissions.

4. **Check the steering committee, if the study has one.** Its members are the principal investigator, sponsor, key opinion leaders (KOLs) and biostatistician. It handles protocol design and amendments, study oversight, and publication and authorship decisions.

5. **Look for all three stopping rules in 10.6.** Futility is conditional power under 20%. Efficacy is crossing a pre-specified boundary. Safety covers excess serious adverse events (SAEs), specific Grade 4 toxicities and deaths exceeding a threshold.

6. **Fill the remaining placeholders.** The template writes the SAE threshold as `[threshold-fold increase]` and the toxicity threshold as `>[X]%`, so both need study-specific values.